An MCP allowlist value that an organization deployed may not be the one that Claude Code enforces. For example, with the lock on, an `allowedMcpServers` list in a managed settings file yields to a list in a higher-ranked MDM policy. Claude Code reports such cases for that list and for `allowManagedMcpServersOnly`, identifying which admin source and which key are not in force. To see the report, run `claude doctor`, or run `/status` inside Claude Code.